The session list for a project in claude.ai's new projects experience (`is_coordinated: true`) is not a complete inventory of what the Compliance API's Delete project removes. The list can leave out some older sessions, and the delete can still remove those sessions, so an export built from the list may have gaps. Sessions are one of three export sources for a Claude Enterprise organization preparing this permanent delete. The other two are the project's attachments and the chats of the project's owner, which List chats finds.